The `advisor-tool-2026-03-01` beta header is still required on a Claude API follow-up request that drops the advisor tool from `tools` while the history holds `advisor_tool_result` blocks. The API needs the header to accept those blocks. It keeps them, and the model cannot call the advisor in that request. Dropping the tool also requires that no advisor call is still pending. The header covers the advisor result blocks and does not cover thinking blocks, so a history that contains thinking blocks can still draw a 400 error.